A freelance nutrition writer has just published a long article, and she wants it to keep drawing readers after the first day. Writing fresh promotional posts every morning would take time from her next piece. She wonders whether the article she already has could feed her accounts for a while.

Social Media & Scheduling - Automations.app, a plugin in the Claude marketplace, addresses this case. According to its listing, the plugin turns a website URL, an article, or a launch into two weeks of social media posts. Her article is one of those three named starting points, and the stated output is two weeks of posts built from it. Had she been promoting her whole site, she could have started from its URL; for a new course or book, the launch itself would be the input.